A physician who splits his week between a hospital ward and a university lab has been using Claude Science, the scientific research tools in Claude, to review literature and analyze study data. One afternoon he wonders whether he could also use it to interpret a patient's test results and settle on a diagnosis.

Claude Science is the wrong tool for that job. It is a research tool and isn't intended for clinical or diagnostic use. His lab work is a fit: Claude can check papers and scientific databases, propose hypotheses, write and run analysis code, and draft a manuscript. The **Claude Science: Life sciences** plugins cover multidisciplinary fields in biology, chemistry, and clinical research, but diagnosing a patient falls outside what Claude Science is intended for. In the research setting too, Claude can make mistakes, so he should check results before relying on them.